The content team at a city museum wants short audio-guide scripts drafted for each exhibit, and the museum's developer has started hand-writing HTTP requests to Claude from the TypeScript admin panel's server code. The Claude API has a TypeScript SDK that takes over that work. It is published on npm under the name `@anthropic-ai/sdk`, and one command adds it to the project:

```bash
npm install @anthropic-ai/sdk
```

The package's default export is the client class, brought in with a single import line. The developer then creates a client and sends requests through its methods, such as `client.messages.create`.

```typescript
import Anthropic from "@anthropic-ai/sdk";

const client = new Anthropic();
```

The scoped package name is the same in both places: `@anthropic-ai/sdk` in the install command and `"@anthropic-ai/sdk"` in the import.